**When the enable command can't find one of the services**

An engineer at a grocery-delivery company is preparing a project for a substitution-suggestion feature. Her manager completed the Marketplace purchase from his own account. She runs this command under hers:

```bash
gcloud services enable claude.googleapis.com \
  anthropic-managed-claude.cloudpartnerservices.goog \
  --project=my-project-id
```

The command can't find `anthropic-managed-claude.cloudpartnerservices.goog`, although the spelling is right.

This is a known setup problem for Claude Models on Google Cloud (Anthropic managed), the Anthropic-run Claude API reached through Google Cloud. The service in question is the Marketplace service that attributes a project's usage to the subscription. The fix is to run the command as the account that completed the Marketplace purchase, which here means her manager's account. Contacting the company's Anthropic account representative is the other route.